**Q: Who writes the prompts for inline agents in Claude Managed Agents? Am I supposed to register them somewhere ahead of time?**

There's nothing to register. An inline agent isn't saved, and it comes into being at the moment work is handed out. Who defines it depends on the route:

- Under `subagents`, the agent that the session runs defines an inline agent when it delegates a task.
- Under `workflows`, the workflow (a program that runs many agents in the background and combines their results) defines the inline agents and writes a system prompt for each one.

`subagents.inline_agents` and `workflows.inline_agents` turn these on or off, and both are on by default with the `multiagent_20261001` type. That type is part of the Managed Agents beta (`managed-agents-2026-04-01`) and is unavailable on Amazon Bedrock.